**What the monitoring agent does about failing tests or post-deploy errors**

A jump in 5xx errors after a deploy, with a deployment inside the window, leads the Claude monitoring agent to trigger the rollback pipeline the team already has. A jump in the CI test failure rate leads it to quarantine the flaky test or open a revert PR, leaving the decision to the review gate. Both responses are examples the AI-native SDLC playbook gives for a metric rising more than three standard deviations above its mean, the level called a 3σ breach.